**Q: Grader gave me one score per test question. How do I get one number for the whole prompt?**

Take the average. In a prompt evaluation workflow for Claude, a grader scores each response, typically from 1 to 10, and the average of those scores across all questions in the eval dataset (your sample inputs) is the objective measurement of that prompt. Claude Academy works through an example with three questions. The math question scores 10, the oatmeal question scores 4, and the Moon question scores 9, which gives (10 + 4 + 9) ÷ 3 = 7.66. That first average is your baseline score. After you revise the prompt and run the process again, you compare the new average against it.